**`%LOCALAPPDATA%\Claude-Data`**

`%LOCALAPPDATA%\Claude-Data` became the data folder for Claude Desktop on Windows in v5.1231.0 (2026-11-10). The release had new installs start in that folder on Windows 10 21H2 or later and on Windows Server 2022, as on Windows 11. Existing data was set to move there on Windows 10 21H2 or later. Two kinds of install were left unchanged: the Microsoft Store version and third-party deployments.